**Nothing to add to the request headers when agents start delegating**

A team upgrading a single Claude Managed Agents agent into a coordinator with subagents might look for a second beta flag to opt into. There isn't one. Multiagent runs under the same beta as the rest of Managed Agents, and SDK users don't set even that header by hand: it is applied to every `client.beta.agents.*` and `client.beta.sessions.*` call. The value the SDK sends is `managed-agents-2026-04-01`.